**Claude for Financial Advisors: what it is**

Claude for Financial Advisors is a plugin, meaning a bundle of skills, that a user installs from the plugin directory in Claude. Anthropic is explicit that it is neither a new model nor a separate app. The plugin is tuned for an advisory practice. It brings connections to the systems advisors already use, ready-made workflows for meeting prep, follow-up, portfolio reviews and compliance checks, and a guided setup.